**My skill already exists. Where do I add a new version of it, and can I see all the versions it has? I'm using Python.**

Use `client.beta.skills.versions`, the beta sub-resource in the Anthropic Python SDK that manages skill versions. To add one, call `create(skill_id, **params)`. It posts to /v1/skills/{skill_id}/versions and returns a `BetaSkillVersion`. To see what exists, call `list(skill_id, **params)`, which makes a GET request to that same /v1/skills/{skill_id}/versions path and returns a `SyncPageCursor[BetaSkillVersion]`. Both methods take the skill's ID as their first argument.

```python
new_version = client.beta.skills.versions.create(skill_id, **params)
versions = client.beta.skills.versions.list(skill_id)
```